The README for Anthropic's "Ship Your First Managed Agent" workshop carries a warning about shared credentials: "A shared key is still a shared key." Although the app puts a per-user handle in resource names, anyone holding the Anthropic API key can read or delete anything that key can reach. Organisers are advised to do three things: create the key in a workspace used only for the workshop, set a spend limit, and delete the key afterwards.